**Worked example: reading a Priority Tier commitment against live traffic**

Suppose a company bought a Priority Tier commitment on the Claude API before sales of them ended. Priority Tier, one of the now-legacy service tiers, puts a request ahead of all other requests. The example contract fills in the four parts that make up every commitment:

| Part | Example value |
| --- | --- |
| Input tokens per minute | 10,000 |
| Output tokens per minute | 10,000 |
| Duration | 6 months (the possible terms are 1, 3, 6 or 12 months) |
| Model version | Claude Sonnet 4.6 |

The company sends a Messages API request to `claude-sonnet-4-6` with `service_tier="auto"`, and the response includes these headers:

```text
anthropic-priority-input-tokens-limit: 10000
anthropic-priority-input-tokens-remaining: 9618
```

Next comes a request carrying 12,000 ordinary input tokens, which count one for one against capacity. Only 9,618 priority input tokens remain, so the commitment cannot cover it. The API does not reject the request for that reason. It drops automatically to the standard tier, the default tier, where availability is best effort.

That difference matters to anyone quoting reliability numbers. Priority Tier aims for 99.5 percent uptime using prioritized computational resources, and the figure is a target for that tier. The 12,000-token request ran outside of it.

One separate check can still cause a refusal. A request assigned to Priority Tier draws on both the committed capacity and the organization's regular rate limits, and it is declined if serving it would exceed those rate limits.

The 6-month term sets the horizon for all of this: since commitments are no longer sold, the company can use Priority Tier only through its contract end date.